Scoping an AWS KMS customer-managed encryption key (CMEK) to one Anthropic Workspace's encryption compartment requires naming that compartment in the KMS key-policy condition, in the case of a key that isn't bound to a user profile. The identifier to use is the Workspace's `compartment_id`, which the `anthropic_workspaces` data source of the Anthropic Terraform provider returns for each entry in `items`. For keys on GCP or Azure the step is unnecessary, since Anthropic enforces the compartment binding automatically on those clouds.